**Q: I'm writing an MCP client and want my tool list to stay current when the server adds or removes tools. What's the handshake?**

You subscribe, wait for a signal, then fetch again. With the Model Context Protocol (MCP) specification version 2026-07-28, and a server that declared the `listChanged` capability for tools, the exchange runs like this:

1. Your client sends `subscriptions/listen` with `toolsListChanged: true`.
2. The server answers with `notifications/subscriptions/acknowledged`.
3. When the available tools later change, the server sends `notifications/tools/list_changed`.
4. Your client calls `tools/list` again and receives the updated tools.

So treat the notification as a cue to refetch: the new set of tools comes back in the response to that second `tools/list` request.